**Q: Can Claude actually operate a desktop app, or can it only tell me which buttons to press?**

It can operate the app. The computer use tool on Claude Platform gives Claude three things: the ability to take screenshots, control of the mouse, and control of the keyboard. With those, Claude interacts with a desktop environment autonomously. It requests a screenshot to see what's on the screen, then requests actions such as clicking or typing. Your application carries out each request in an environment you control. To turn this on through the Claude API, declare the toolset in the `tools` array of a Messages API request as `{"type": "computer_toolset_20260801"}`, using a model that supports that version, such as `claude-opus-5-6`.